**Starting from an empty folder, how do I set up TypeScript for the Claude Agent SDK?**

*I'm fairly new to Node. I have a blank directory and want to write my first agent in TypeScript. What do I type, and what is each part for?*

With Node.js 18.14 or later installed, run these four commands in the folder:

```bash
npm init -y
npm pkg set type=module
npm install @anthropic-ai/claude-agent-sdk
npm install --save-dev tsx
```

The second command sets `"type": "module"` in `package.json`, which lets your agent script use top-level `await`. The third installs the Claude Agent SDK itself. The last adds tsx as a development dependency, a tool that runs TypeScript files directly. When an install succeeds, npm prints `added N packages`.